**List Plugin Marketplaces (Claude API)**

List Plugin Marketplaces is one of the Claude API's beta Organization endpoints. It returns the plugin marketplaces that Plugins live in, sorted newest first. The list covers both the marketplaces owned by the organization itself and the personal marketplaces that belong to the organization's members.

```
GET /v1/organizations/plugin_marketplaces
```